"How do we get our application in?" asks an architecture firm that subscribes to a building-code Q&A assistant. The vendor's customer-success developer is drafting a reply and deciding whether to generate a sign-up URL right away.

For a customer who applies to Anthropic for Enterprise Frontier Safeguards (EFS), the platform first sends Anthropic's instructions titled "Apply from a vendor's link". When the firm is ready, the platform creates an enrollment link for the user profile that covers the firm's internal use. If the firm says it has already linked that user profile, no enrollment link is needed.

One kind of vendor has an earlier task. A platform with a non-promptable offering checks which customers it can serve with EFS before it sends any links. Throughout the application, the firm is served as a customer without EFS.